**Q: Someone new joined my client call and they're not in HubSpot. How would the crm-autopilot skill deal with them, and where would it even get their company from?**

In the log-call example for crm-autopilot, a skill in Anthropic's small-business plugin, each external attendee is looked up in HubSpot by email address. When one doesn't exist, Claude announces the contact creation before writing anything. For the sample attendee, the announcement is:

> "Ben Rivera (ben.rivera@acme.com) isn't in HubSpot. Creating the contact and associating to the Acme Q2 Expansion deal."

The contact is then created with `email`, `firstname`, `lastname` and `company`. The company is inferred from the email domain, so `ben.rivera@acme.com` yields `company: Acme`, alongside `firstname: Ben` and `lastname: Rivera`. The new contact is also associated to the deal.